**Questions and Answers: The risk-assessment Skill in Anthropic's Operations Plugin**

*When does the skill apply?*
The risk-assessment skill, part of the Operations plugin in Anthropic's anthropics/knowledge-work-plugins repository, is meant for a user who is evaluating risks associated with a project, vendor, process, or decision. Its description also names trigger phrases: "what could go wrong", "risk register", "risk assessment" and "what are the risks".

*How is the severity of a risk decided?*
A 3×3 risk assessment matrix sets it. One axis holds likelihood at High, Medium or Low, and the other holds impact at Low, Medium or High. Each pairing maps to a risk level of Critical, High, Medium or Low.

*What earns a Critical rating?*
Only a risk with both high likelihood and high impact is Critical. High impact alone is not enough, and neither is high likelihood alone.

*Does the skill look beyond processes and budgets?*
Yes, its categories include Strategic, Reputational and Security. Market changes, competitive threats and technology shifts are its examples of strategic risk. For reputational risk it lists customer impact, public perception and partner relationships. Under security it places data breaches, access control failures and third-party vulnerabilities.

*What is Claude told to deliver?*
The output is a risk register, meaning a structured record of each risk. The instruction reads: "Produce a prioritized risk register with specific, actionable mitigations." A mitigation is what is being done to reduce a risk's likelihood or impact.

*Which risks get the attention?*
The skill tells Claude to "focus on risks that are controllable and material."